**The `imageData` parameter of Zoom's `drawImage()`**

`imageData` is the required input to `drawImage()` in the Zoom Apps SDK Layers API. It has to be a standard JavaScript `ImageData` object holding width, height and pixel bytes. The Layers API reference in the partner-built Zoom plugin (Anthropic's knowledge-work-plugins repository) warns that it is not a base64 data URL. Such an object comes from a canvas:

```javascript
const canvas = document.createElement('canvas');
canvas.width = 1280;
canvas.height = 720;
const ctx = canvas.getContext('2d');
// ... draw on canvas ...
const imageData = ctx.getImageData(0, 0, canvas.width, canvas.height);

const { imageId } = await zoomSdk.drawImage({
  imageData,
  x: 0, y: 0,
  zIndex: 0
});
```